**Glossary: five terms for reasoning about Claude API stability**

**`anthropic-version` header.** The request header that names the API version a call to the Claude API is written against. Its value is a date, as in `anthropic-version: 2026-10-21`. Code that makes HTTP requests by hand must send it; Anthropic's client SDK adds it on the caller's behalf.

**Preserved parameter.** An input or output parameter that already exists in a given API version. Anthropic keeps both kinds in place for that version, and in general it will not break usage that follows the documented API reference.

**In-version change.** A change that can reach a client whose header value stays the same. Four are possible: a new optional input, an additional value in the output, a change in the conditions that produce a specific error type, and a new variant of an enum-like output value.

**Enum-like output value.** An output whose value is one of a set of variants, where the set may grow. Streaming event types are an example. A client that pins its `anthropic-version` can still meet an event type that did not exist when the client was written, so its parser needs a branch for unrecognized types.

**Named event.** A server-sent event (SSE) that carries an event name, in contrast to a data-only event, which has no name. The streaming format that arrived with Claude API version `2023-06-01` made every event a named event.